To halve spending, a developer of a recipe-sharing app plans to turn down how hard Claude Sonnet 5.5 works on automated pull requests. The control on Claude Platform is effort, a setting that trades intelligence for cost, and Claude Sonnet 5.5 defaults to `high`.

Anthropic's internal agentic-coding benchmark shows what one step down did on 370 repository tasks, with one attempt per task. At `medium`, Claude Sonnet 5.5 scored 62.7% for $0.16 USD per attempt. At `high`, it scored 77.8% for $0.33 USD. The lower setting cost about 48% as much per attempt and gave up about 15 points. The saving is close to the half that the developer wants, but more pull requests would fail their tests if the app's tasks behave like the benchmark's. She should try `medium` on her own repository before switching.